**Q: A token is a token, right? I plan to reuse token counts measured on Claude Sonnet 4.6 to forecast spend on newer Claude models.**

Those counts will run low. Claude Sonnet 4.6 and earlier models use the previous tokenizer, the component that splits text into tokens. Claude 4.7 and later models, along with Claude Mythos Preview, use a newer one. It contributes to their improved performance on a wide range of tasks, and it produces approximately 30% more tokens for the same text.

As a rough guide, text that measured 1 million tokens on Claude Sonnet 4.6 would be about 1.3 million with the newer tokenizer. The exact increase depends on your content and workload shape. Because Claude models are priced per million tokens, adjust the token counts in your forecast along with the rates.